**Total beginner: how do I tell Anthropic about our bucket from Python and confirm it worked?**

*We're setting up customer-owned storage on Amazon S3 and I'd rather script it than click around.*

Use the Anthropic Python SDK's beta Admin API method for External Storage, Anthropic's record of your bucket in Enterprise Frontier Safeguards (EFS, in beta). First set `ANTHROPIC_AUTH_TOKEN` to an `org:admin` access token from an admin account and unset `ANTHROPIC_API_KEY`.

```python
import anthropic

client = anthropic.Anthropic()

storage = client.beta.organization.external_storage.create(
    display_name="Claude retention",
    provider_config={
        "type": "aws",
        "account_id": "111122223333",
        "bucket_name": "acme-claude-retention",
        "region": "us-east-1",
    },
)

print(f"id: {storage.id}")
print(f"status: {storage.status.type}")
```

Swap in your own account, bucket name and region. The returned object exposes the record's ID as `storage.id` and its state as `storage.status.type`, which reads `pending_configuration` after registration.